**My support bot's sessions are about to overflow the context window. What are my options?**

*Some customers chat for hours. I started sketching a job that condenses old messages, but before I build it, does the Claude API already handle this?*

It does, through a feature called compaction. Claude writes a summary of the older turns on the server, and that summary takes their place in the conversation. A long chat or a long agent task then stays inside the context window, and you write no summarization code yourself.

There are two server-side kinds, both in beta: compaction on demand, which you trigger with a request, and compaction at a token threshold, which the API triggers when input tokens reach a level you set. Start with compaction on demand wherever it is available.